`ant` CLI 1.11.0, released on 2026-06-09, added API support for the `claude-mythos-5` and `claude-fable-5` models, along with support for server-side fallbacks on refusal. Some API providers do not support server-side fallbacks, and for those providers this version of Anthropic's command-line tool added client-side fallbacks middleware. Small updates to Managed Agents types were also included.